**`{"type": "browser_toolset_20260801"}` in `tools`**

This object declares the browser use tool in a Claude Messages API request. It takes no `name`, and other tools may be listed beside it. Pair it with a user prompt that calls for working with webpages. In Python:

```python
client = anthropic.Anthropic()

response = client.messages.create(
    model="claude-opus-5-6",
    max_tokens=2048,
    tools=[{"type": "browser_toolset_20260801"}],
    messages=[
        {
            "role": "user",
            "content": "Open example.com and tell me what the pricing page lists.",
        }
    ],
)
```

The response from `claude-opus-5-6` ends with `stop_reason: "tool_use"` and holds one or more calls to member tools, the individual browser operations in the toolset.